**What's the neatest way in Python to set up a browser driver and a desktop driver together and hand both to Claude Opus 5.6?**

Use one `with` statement for both instances and create the tool runner inside it. These toolsets are in beta in the Claude Python SDK. `MyBrowser` and `MyDesktop` stand for your own driver classes, `backend` and `display` are what they operate, `url_policy` checks each `navigate` to a URL, and `confirm` approves or refuses desktop calls.

```python
with (
    MyBrowser(backend, url_policy=url_policy) as browser,
    MyDesktop(display, confirm=confirm) as desktop,
):
    runner = client.beta.messages.tool_runner(
        model="claude-opus-5-6",
        max_tokens=1024,
        tools=[browser, desktop],
        messages=[
            {
                "role": "user",
                "content": "Type the example.com page title into the open editor.",
            }
        ],
        stream=True,
        run_tools_eagerly=True,
    )
    for stream in runner:
        print(stream.get_final_message())
```

Because `stream=True` is set, the loop yields streams, and `get_final_message()` gives you each completed message.